**A guest policy of `allow`, and other findings**

Suppose collected data shows one Slack channel whose guest policy is `allow`, and another that was never approved but has Claude turned on. If the organization's policy forbids these, both should be marked, along with any forbidden access. What counts as a finding depends on that policy. Marking them is the seventh and last step of auditing every channel through the Claude Tag API, a beta feature for Claude Enterprise organizations only.